**Plugin pinning and installed plugin search in Claude Code**

Plugin pinning arrived in Claude Code 2.1.14 on January 20, 2026. It let a plugin be pinned to a specific git commit SHA (the hash that identifies one commit), which allowed marketplace entries to install exact versions. The installed plugins list gained search in the same release: typing filtered the list by name or description.